Enterprise Frontier Safeguards matters to the vendor as well as to applicants when a Claude Platform vendor's customers (end customers) apply to Anthropic for zero data retention (ZDR). Anthropic must approve the vendor's company for it, and a company that isn't approved applies. Two things are not required: the vendor needn't set up Enterprise Frontier Safeguards, and it needn't be approved yet to accept the Platform Zero Data Retention terms.